An hour before a leadership meeting, product designer Kofi reads the weekly summary that Claude in Chrome assembled from his analytics dashboards. Onboarding conversion is lower than last week's 78%, and he knows someone will ask why.

He can get more detail in the same conversation. When a metric looks off, Claude in Chrome can be asked in a follow-up prompt to investigate before the report is shared. Claude goes back into the analytics tool through Kofi's logged-in Chrome session. He writes:

```
The onboarding conversion dropped from 78% last week. Can you go into
Mixpanel and show me where in the flow people are dropping off?
I need to understand this before the meeting.
```

The prompt names the metric, the tool to open and the detail he wants, which here is the point in the onboarding flow where people leave.